**Helm, Docker Compose and added hosts compared in the Claude Enterprise MCP tunnel check**

Where the tunnel stack runs changes how an engineer gathers certificate authority (CA) fingerprints for an MCP tunnel check in Claude Enterprise. The check has four steps: list the CAs in use, add any other CA that a proxy might still serve, allow for a CA whose fingerprint was never recorded, and hand the list to the Owner for comparison with the tunnel's page. Deployment type matters in the first two.

**Listing the CAs in use**

| Deployment | How its CA is identified |
| --- | --- |
| Helm install | Print the fingerprint with that install's own name and cluster context |
| Docker Compose install | Print the fingerprint with that install's own deployment directory |
| Added host | Uses its first host's CA |

Every install of the tunnel is printed, whether it is running or stopped. Two installs in the same cluster or on the same host are each printed.

**Adding CAs that a proxy might still serve**

An added host shares its first host's CA, but its proxy still has to be considered in the second step, in both directions of a CA change:

- *Moving from old to new.* If the replacement failed or isn't finished, or a CA was lost, a proxy might still serve the old server certificate. Take the old fingerprint from your records and add it.
- *Moving from new back to old.* If you returned to the old CA, a proxy might still serve a certificate from the new one. Add the new CA's fingerprint.

For example, a Docker Compose tunnel with one added host and a half-finished replacement can list two fingerprints: the one that the first host prints and the old one from your records.